An estimator finishing setup of Claude for Manufacturing expects to be asked only who in finance holds the cost figures. Group 10 of the interview in the plugin's `onboarding` skill asks for the actual values, not a pointer to their owner. It covers four commercially sensitive items: labor rate, burden rate, margin rules and downtime cost per hour.

Before asking him anything, Claude checks the four `MFG_*` environment variables by name, without printing their contents. Any variable that is already set is recorded as *set in environment* and the matching question is skipped. If his IT team has configured the margin rules in `MFG_MARGIN_RULES`, for example, he won't be asked about margin at all, and Claude asks only for the rates that remain unset.